**Q: Where does my agent's report end up after a run, and what changes if I want a spreadsheet or slides?**

In the launch-your-agent skill's founder interview for Claude Managed Agents, this is settled in Q4, "Outputs", which asks: "What artifact comes out, and where does it need to land?" A Markdown, text or JSON report takes the default route: the agent writes it to `/mnt/session/outputs/`, and you fetch it through the Files API. Office-style formats each map to an Anthropic skill. A spreadsheet uses `xlsx`, a deck uses `pptx`, a document uses `docx`, and a PDF uses `pdf`. A weekly summary in Markdown therefore needs only the default, while the same summary as slides adds the `pptx` skill.